**Building an Agent Skill that merges a folder of reports into one cited summary, zero code involved. What would a sensible workflow be?**

A checklist workflow fits, because the pattern suits any complex, multistep process, analysis tasks without code included. The Skill gives Claude a checklist to copy into its response and tick off, then describes each step. A research synthesis version has five:

1. Read all source documents in the `sources/` directory, noting main arguments and evidence.
2. Identify key themes, including where sources agree or disagree.
3. Cross-reference claims, noting which source supports each point.
4. Create a structured summary by theme: main claim, supporting evidence and any conflicting viewpoints.
5. Verify citations.

The final step loops back. If citations turn out to be incomplete, the workflow returns to Step 3.